Nights and weekends, a solo developer maintains a dental-office scheduling bot and hand-tests one setting at a time. He would hand that chore to a tool if he were sure it wouldn't start running evaluations on his account unasked.

The Claude API skill's `hillclimb` command fits. It searches for a cheaper or better configuration by trying changes such as effort level, model and prompt edits against an evaluation set. Before spending anything, it asks four questions, presents a plan and waits for approval. In Anthropic's first search on the tau2-bench retail benchmark, run September 6, 2026, the last question began:

```
One pass over the full set is 114 cases x 1 rep on claude-opus-5, roughly 22 minutes.
```

That plan left the user simulator, grader, caching, temperature and tasks unchanged. Once approved, a search does cost money: that one spent $179 USD on evaluation runs and $228 USD on its own tokens.